**Q: So Anthropic's dpa-review skill tells me when a Transfer Impact Assessment is needed but leaves the assessment to us? And what about terms worse than our fallbacks?**

You have the first part right. The `dpa-review` skill in the privacy-legal plugin of the claude-for-legal repository does not perform the Transfer Impact Assessment itself. It flags when one is needed as part of reviewing a Data Processing Agreement (DPA).

On the second part, the skill also stops short of deciding. Fallbacks are the positions in your team's playbook, kept in the config CLAUDE.md, for when a counterparty won't move on an issue. The skill does not decide whether to accept DPA terms outside those fallbacks, and it routes them per the escalation table instead.